An NVIDIA card sits idle in Kofi's Windows workstation while his protein image analysis runs in Claude Science's default virtual machine, which is kept separate from his other software.

The setting he needs is **Run directly on this PC** in the Claude desktop app. In a chat that uses his PC, he selects **Compute**, selects the PC, and turns it on. The choice applies to all his Claude Science chats on that PC. It requires app version 19.28495 or later (Arm version 19.39161 or later on Arm PCs) and Windows 11 24H2 or later with the November 2026 update. On Team and Enterprise plans, an Owner must allow it.

Code can then use his GPU and installed software, at a cost in protection. His files are less protected than in the virtual machine, malicious code could reach them, and code can permanently delete files in folders he adds.